**We deactivated an organization last week and moved another to a new billing account. I figured the deactivated one would vanish from Claude for Government tenant analytics. Will it?**

It stays. On the tenant admin portal's **Analytics** page (beta), deactivated organizations are listed alongside the others, and their usage counts in the totals. If you want a report without it, clear its checkbox in the **Organizations** list and click **Apply**.

As for the organization that moved, the billing account shown for each organization is the one it uses today. It appears with its new billing account even when the days you load come from before the move.